The payments team shares a monorepo with six other teams. They want their own approval rules for their service's API code without crowding the file that the platform group maintains at the root.

Claude Approvals allows a directory to have its own policy file beside the root one. The team adds `services/billing/.claude/approvals.yml`:

```yaml
version: 1
rules:
  - purpose: "Billing API changes take two people."
    paths: ["api/**"]
    verdict: { claude: comments, seats: 2 }
```

Patterns under `paths` start at that directory, so `api/**` matches the files under `services/billing/api/`. The file can also use the `locals`, which are named values for reuse, of the policy files above it. Like any policy file, it applies once it's merged into the default branch.